**Q: Getting 404 from the Compliance API user_preferences endpoint. We're on Team. UUID is right.**

The plan is the cause. `GET /v1/compliance/organizations/{org_uuid}/user_preferences`, the beta Claude Compliance API endpoint that lists members' "Instructions for Claude" and Cowork "Global instructions" text, works only for Enterprise organizations. Every other kind of organization returns a 404, and that includes organizations on the Team plan and Console organizations. A correct `org_uuid` doesn't change the result for a Team organization. To get data back, the UUID in the path has to identify an Enterprise organization.